**I'm curious what the finished profile from /explore-data looks like. What does it say about the table as a whole, and how is it laid out?**

For the whole table, the /explore-data skill in the data plugin of Anthropic's knowledge-work-plugins repository calls for four metrics. These are the total row count, the column count with a breakdown by type, the approximate table size if metadata provides it, and the date range coverage, taken as the minimum and maximum of the date columns. As for layout, the skill tells Claude to present the profile as a clean summary table grouped by column type: dimensions, metrics, dates and IDs.